**Why does my colleague have features I don't?**

*Same agency, same Claude for Government, both on Claude Desktop. She can have Claude work in her folders and she has Code. I have neither. Shouldn't everyone get the same app?*

Not necessarily. Which features you have, such as web search, working in folders, and Code, is decided by your organization's settings and by your computer. Two colleagues can therefore see different things. If something is missing for you, ask your organization's owner.

App version can also change how things look: version 4 or later has one message box, while earlier versions offer a choice between Chat and Cowork.